Reviewing a proposed deployment, a security architect raises a worry: the other side of the deal uploads files that an agent will read, and nothing stops them from planting text in those files.

The `diligence-grid` managed-agent template in Anthropic's anthropics/claude-for-legal repository starts from the same assumption. It treats documents in the virtual data room (contracts, board minutes, side letters and counterparty uploads) as untrusted input, because a counterparty-uploaded contract can contain strings meant to manipulate the reviewer or the downstream toolchain.

Its answer is four-tier isolation, which the README says "keeps the Write hand and the MCP hand away from the documents." The work is split among `doc-reader`, `extractor`, the `normalizer`/orchestrator and `grid-writer`. Only the first two touch untrusted documents, and they do so read-only, while `grid-writer`, which holds the `Write` tool, does not touch them.